**Flags passed to `init` in a Docker Compose MCP tunnel**

`init` is the command that the `setup` service runs in the reference Compose file for a Claude Enterprise MCP tunnel. The tunnel ID and domain come from `.env`, and the remaining values are written in the file:

```yaml
    command:
      - init
      - --api-url=https://api.anthropic.com
      - --output=dir:/data
      - --transport=relay
      - --tunnel-id=${TUNNEL_ID:?}
      - --tunnel-domain=${TUNNEL_DOMAIN:?}
      - --skip-token
      - --register-ca
    volumes:
      - ./data:/data
```

No other service mounts all of `./data`. The `mcp-proxy` and `tunnel-client` services receive individual files only.